Only the Google API hosts that Claude calls are needed in `allowed_hosts` when a Claude Tag Bundle authenticates with a Google Cloud service account; listing Google's token host is unnecessary. Claude Tag is the party that fetches the access token, and it then adds the token to Claude's request. To get this behavior from the Claude Tag API (beta, Claude Enterprise organizations only), set `auth.type` to `gcp_service_account_key`.